**My Admin API key reads the Compliance API Activity Feed fine. Can I use it later to translate the file IDs I've collected into names?**

Plan differently on both counts. Reading the feed takes `read:compliance_activities`, but looking up a name or title takes a Compliance Access Key with the `read:compliance_user_data` scope. With that key, send the activity's ID to the matching metadata endpoint: a `claude_file_*` ID for a file, `claude_proj_doc_*` for a project document, or `claude_artifact_version_*` for an artifact.

Waiting carries a risk too. After the file, document, or artifact is deleted, the name or title can't be looked up anymore. An activity with no such ID can't be resolved at all, and the activity's own `filename` and `title` fields are `null`, empty, or omitted as of September 24, 2026.